**Q: Our company is on Enterprise. A friend with a personal Pro account runs Cowork in a side panel in Chrome and loves it. I installed the same thing and can't get it. Is it not offered to businesses?**

It is offered to businesses. Claude Cowork in the Claude in Chrome side panel is available on all paid plans: Pro, Max, Ultra, Team, and Enterprise. Enterprise adds a condition that your friend's Pro plan doesn't have. An owner of the organization needs to enable two things, Claude in Chrome and Cowork in the cloud (sessions that run on Anthropic's infrastructure). Turning on only one of them isn't enough, so ask an owner to check both.